When items merely move from one period to another, the resulting variance is a timing effect and does not reflect a true change in run rate. A shift in composition among items with different rates or margins is a mix effect. Volume changes are valued at the prior period's rates, whereas rate or price changes are valued at the current period's volume. These definitions belong to the variance decomposition guidance in the financial-statements skill, which Anthropic distributes in its finance plugin (anthropics/knowledge-work-plugins).